**My parser expects a bare JSON array from the role permissions call. Is that what the Claude API sends back?**

No. A successful HTTP 200 response from List RBAC Role Permissions (`GET /v1/organizations/rbac_roles/{rbac_role_id}/permissions`, Claude Enterprise organizations only) is a JSON object with three top-level fields. The array you want is under `data`. Beside it, `has_more` is a boolean saying whether results exist beyond this page, and `next_page` is a string or null cursor for fetching the next one.

```json
{
  "data": [
    {
      "action": "use",
      "resource": {
        "organization_id": "3c4f5e6d-7a8b-49c0-9d1e-2f3a4b5c6d7e",
        "type": "organization"
      },
      "type": "rbac_role_permission"
    }
  ],
  "has_more": true,
  "next_page": "eyJjdXJzb3IiOiAicmJhY19yb2xlXzAxIn0"
}
```

Have your parser read the object first and then iterate over `data`.